# Decision guide: locating a live dashboard in Claude for Manufacturing

The Claude for Manufacturing plugin publishes two live dashboards per site to the Claude artifact store, titled `<Site>: Operations Command Center` and `<Site>: Quality Register`. Its rules make a skill look the dashboard up on every run, because a scheduled run begins in a fresh session and remembers nothing of earlier runs. Whether such an unattended session can publish artifacts at all has not been tested.

**Is a URL stored?** The Open work page holds a `## Dashboards` block with one line per dashboard. If that line has a URL, the skill calls the `Artifact` action `read` on it. A successful read identifies the dashboard.

**Is the URL missing, or does it no longer open?** The skill calls `list`, looks for an exact match on the fixed title, and writes the URL it finds back to the `## Dashboards` line.

**Do two artifacts carry the exact title?** The one named by the stored URL wins. Without a stored URL, the skill takes the most recently updated artifact and names both URLs in its output. An unattended run has nobody to ask, so it states which one it used.

**Did both lookups come back empty?** Only then does the skill create a dashboard.

One case defeats the lookup. If someone renames the artifact and the stored URL is also lost, the next run finds nothing and creates a second dashboard. Any creation on a run other than the first therefore has to be flagged:

> *"No dashboard titled 'Fairview: Operations Command Center' was found, so a new one was created. If you renamed the old one, its history is still there; rename it back and delete this one."*